From days to hours is how far the cycle for deploying a new video or image model shrank at one startup, according to its CEO. That cycle covers building new skills, evaluations and routing logic for the model and running production testing. The shorter cycle meant production issues could be found and fixed within a single session, leverage that he said "changes everything" against competitors with 10x the headcount. The tool he credited was Claude Code, and the speaker was Alex Mashrabov, co-founder and CEO of Higgsfield, quoted in Michael Segner's "The Claude Code guide for startups" of August 20, 2026.